**Briefing: The Numbers Tabnine Reported After Integrating Claude**

*Subject:* Tabnine, an AI coding assistant. All figures come from Anthropic's case study on the company.

| Measure | Reported result |
|---|---|
| Messages handled with Claude | Hundreds of thousands per hour |
| Answer speed | Up to 50% faster than other models |
| Generating summaries of code or documentation | 50% faster than other models Tabnine tested |
| Free-to-paid user conversions | 20% increase |
| Monthly customer churn | 20-30% decrease |

**Method.** Tabnine measures Claude's impact through real-world usage data. The summary figure is the example given of such data.

**Two speed figures.** The number 50% appears twice with different scope. For answers in general, the claim is "up to" 50% faster than other models. For one task, producing summaries of code or documentation, Tabnine found Claude 50% faster than the other models it had tested.

**Business measures.** A free-to-paid conversion is a free user becoming a paying one, and churn is the loss of existing customers. Since Tabnine integrated Claude, conversions went up by 20% and monthly churn came down by 20-30%.

**Spread inside customer organizations.** One further effect is described without a number. Customers who have seen the value in coding often extend their usage to customer service and internal knowledge management. The case study says this makes Tabnine "stickier" within organizations.